# Questions about keys in Claude Code agent view

Agent view (`claude agents`) lists Claude Code background sessions, and attaching to a row enters that session's full conversation. The feature is in research preview, so its shortcuts may change.

**Why did repeated `←` presses do nothing on my older version?**
When `←` needs confirmation, the first press shows `Press ← again to open agents`, or `Press ← again to go back to agents` in an attached session. Before v2.1.268, every ignored press restarted the wait, so steady tapping didn't switch until you paused for over a second. Version 2.1.268 made the first press that comes at least a second after the initial one switch, even if quicker presses in between were ignored.

**Can I leave a session while the `/btw` overlay is open?**
Yes, from v2.1.257. That release let `←` detach from an attached session with the overlay open, even mid-answer, and the overlay reopens at the next attach. Earlier, `←` didn't detach in that state.

**Can I rebind agent view's shortcuts?**
Version 2.1.257 made three of them follow `keybindings.json`, which agent view previously ignored, leaving the keys fixed:

| Key | Context | Action or binding |
| - | - | - |
| `Ctrl+S` | `Agents` | `agents:switchView` |
| `Ctrl+T` | `Agents` | `agents:togglePin` |
| `Ctrl+G` | `Chat` | `chat:externalEditor` |

**Is that the same `Ctrl+S` that stashes a prompt?**
The key has a separate job inside an opened background session, where it stashes and restores a prompt. Version 2.1.257 began keeping that stash with the session, so it can be restored after the session's process is stopped and started again. Before then it lived only in the running process, and an idle shutdown or a stop and reopen lost it.